Post-restore cleanup in self-hosted Claude Managed Agents follows a successful test session and covers three items. First, check when it's safe to turn idle cleanup back on. Second, if you paused scheduled deployments, ask their creators to unpause the ones that they still want. Third, if the restored deployment uses the Files API, list the files whose contents are gone by running `cma-server files audit` as the documentation in the new archive shows.